**`Get`, `Update` and `Delete` on `client.Beta.Sessions.Resources`**

These three beta methods of the Anthropic Go SDK act on a single session resource at /v1/sessions/{session_id}/resources/{resource_id}. `Get` uses GET and returns `*anthropic.BetaSessionResourceGetResponseUnion`. `Update` uses POST and returns `*anthropic.BetaSessionResourceUpdateResponseUnion`. `Delete` uses DELETE and returns `*anthropic.BetaManagedAgentsDeleteSessionResource`. Although the path contains two IDs, `resourceID` is the only one passed as a positional argument, and a params struct follows it.

```go
// getParams:    anthropic.BetaSessionResourceGetParams
// updateParams: anthropic.BetaSessionResourceUpdateParams
// deleteParams: anthropic.BetaSessionResourceDeleteParams
res, err := client.Beta.Sessions.Resources.Get(ctx, resourceID, getParams)
updated, err := client.Beta.Sessions.Resources.Update(ctx, resourceID, updateParams)
deleted, err := client.Beta.Sessions.Resources.Delete(ctx, resourceID, deleteParams)
```